Two older behaviors of Claude Code affect oversized requests. Conversations holding enough images used to fail turn after turn with `Request too large (max 32MB). Double press esc to go back and try with a smaller file.`, and that applied to releases before v2.1.212. Separately, the advice about attachments appeared on every rejection for size, even where compacting could not solve it, in releases before v2.1.229.